**Can a workspace limit give one project more capacity than the org has?**

*My plan: create a Production workspace on Claude Platform and set its rate limit way up so we get more throughput than our organization limit. Will that work?*

It won't. Each workspace can have custom spend limits and rate limits, but they only work downward. A workspace limit can hold that workspace under your organization's limits, and it cannot lift the organization's limits.

Their purpose is to guard against overuse and to share resources fairly among workspaces. For your setup, the useful move is restricting the other workspaces. For example, give a Development workspace lower rate limits for testing and experiments, and leave Production with full rate limits.